**Why does the Claude API complain about a keyword like `x-order`?**

*I figured unknown keywords were simply ignored. Instead my structured outputs request returns a 400, and I never typed that keyword into a schema myself.*

Claude structured outputs rejects most keywords that aren't part of JSON Schema, and the 400 error names the offending one. OpenAPI's `nullable` and a custom `x-order` are typical examples.

Such keywords often arrive indirectly. Look in these places:

- Pydantic's `json_schema_extra`
- Zod's `.meta()`
- ArkType's `.configure()`
- An MCP server's schema that you send as a strict tool (a tool with `strict: true`)

Search your model definitions or the server's schema for the name in the error message. Some rules differ on Claude 5.5 and earlier models.